The Compliance API, which records an organization's activity, stays outside the customer's control in one respect: in a Claude Console organization that has Enterprise Frontier Safeguards (EFS, in beta on Claude Platform), you can't turn it off yourself. Its reach through the organization hierarchy is limited, though. When that Claude Console organization has a parent organization, the Compliance API spreads neither to the parent nor to the other organizations under that parent.